**Q: How does Claude Code's privacy mod figure out which scripts a command runs?**

It uses a word match, not a parser. The mod picks out relative names that carry a script's extension, and `./name` with no extension, up to `MOST_SCRIPTS` per line and one level only. Only the line a shell tool runs is searched; a field such as `description` is not. Each script found is then read and checked for the account's email address together with a word that declares who is calling, such as `User-Agent`. Reading the script when it is named closes the case of a script that was made any way and then run.